**Correcting an outdated job title once**

Since her promotion to head chef, Ines has been correcting Claude, which keeps calling her a sous chef. She wants to see what it has stored and fix the error at its root.

Claude's memory can be viewed and edited directly. Ines goes to Settings > Your Claude and selects "Manage" next to Your memory (in the older Settings layout, she opens Settings > Memory). Everything Claude remembers is listed under Topics. She selects a topic to read it, uses the edit icon to change it, or selects "Delete" to remove it. A fix in one topic applies to every conversation from then on.

She can also skip Settings and tell Claude in a chat what to remember, change or forget, for example, "Change my role to head chef." That update applies to her next conversation.